To keep an idle Claude Code self-hosted session alive while its `nightly-build` process runs, `root` can refresh a marker file every minute through cron:

```text
* * * * * pgrep -x nightly-build > /dev/null && touch /var/lib/claude-hold/hold-idle
```

The file doesn't need to exist beforehand, and gaps between touches must be under three minutes. Swap `pgrep` for whatever finds the processes sessions leave on your host, making sure it stops matching after they end, or all idle sessions on the runner remain held up to the cap. The runner learns the path from `--hold-idle-file` (v2.1.311+). Self-hosted environments are in public beta for Team and Enterprise plans.